Cache diagnostics on the Claude API briefly retains a fingerprint of cryptographic hashes and token-count estimates, but it stores neither the prompts nor what Claude returns. Features that behave this way, keeping only minimal and documented technical data, remain usable by an organization with legacy zero data retention (Legacy ZDR). Anthropic labels them with a distinct ZDR eligibility value, "Yes (qualified)".